**Q: After updating Claude Code, `/cost` reports less for my Sonnet 5.5 sessions than I'd expect. I was figuring cache reads at $0.20 per million tokens. Did something break?**

Nothing broke; the rate behind the figure changed. Claude Code 2.1.296 (October 9, 2026) updated its cost figures to price Sonnet 5.5 cache reads at $0.10 per million tokens, where it had used $0.20. Four places picked up the new price: `/cost`, the status line, `--max-budget-usd`, and the SDK's cost figures.

Don't carry the $0.10 over to other models. The price of a cache read differs by model, and this update was about Sonnet 5.5.